# Design note: stop reasons in a tool-using loop on the Claude Messages API

Our agent loop calls `claude-opus-5-6` through the Messages API and branches on `stop_reason`, the response field that says why Claude stopped generating. The loop doesn't enable Resumable Messages (beta), which has separate handling for `tool_use` and `pause_turn`.

**On `tool_use`, execute and reply.** This value means that Claude is calling a tool, so the loop runs it and returns the output. A server tool call may appear without its result block yet. Such a call completes in a later response.

**Result messages carry results only.** The reply is a user message containing the `tool_result` block and no trailing text:

```json
{"role": "user", "content": [{"type": "tool_result", "tool_use_id": "toolu_123", "content": "6912"}]}
```

We never append a text block such as "Here's the result" after it. Doing so establishes a pattern in which user input follows each tool use, and Claude conforms by ending its turn, which can produce an empty `end_turn` response.

**On `pause_turn`, send the content back.** A server-tool loop has reached its iteration limit. The loop continues by returning the assistant content in the next request.

**On `schema_enforcement_failed`, execute nothing.** In rare cases the output doesn't match our schema. The response is thrown away, and any tool calls in it aren't run. For that reason, the loop checks `stop_reason` before it looks for tool calls in `content`.

**On `end_turn`, look for unfinished async calls.** Async tools let us answer a call with `status: "running"` before it finishes. Claude can end its turn while that call is outstanding, so the loop tracks those calls and sends each result once it's ready. If the response is empty while one is still running, the loop doesn't send "Please continue".